# Finding out why a Claude batch request diverged from the prompt cache

When a request in the Claude Message Batches API needs an explanation of how its prompt caching diverged from an earlier request, the API can report one. The developer identifies the earlier request with `previous_message_id`, and the response then contains the explanation in `diagnostics.cache_miss_reason`. That ID is passed through the optional `diagnostics` parameter, the request-level diagnostics setting inside the request's `params`.